A freelance developer has built a small booking app and an AI agent to go with it, and she wants somewhere to put both online without spending a week on servers. While browsing the Claude Marketplace on claude.com, she looks among the agents and products for a hosting option.

One entry there is Railway, which carries the label "Agentic Cloud Infrastructure | Powered by Claude". Railway is a cloud provider for developers, and its Marketplace listing says that developers use it to ship apps, databases and agents to production in minutes on what it calls the all-in-one intelligent cloud. All three things she needs to host are named in that claim: the app itself, the database behind it and the agent. She can find the Railway listing at claude.com/marketplace/agents-products/railway.